**Team memo: how our PHP tool sets up tracing for its Claude clients**

Our command-line tool uses the Anthropic PHP SDK, and while we develop it we print OpenTelemetry spans to the console. Please keep the startup file in this shape.

```php
use Anthropic\Client;
use OpenTelemetry\API\Trace\Propagation\TraceContextPropagator;
use OpenTelemetry\SDK\Sdk;
use OpenTelemetry\SDK\Trace\SpanExporter\ConsoleSpanExporterFactory;
use OpenTelemetry\SDK\Trace\SpanProcessor\SimpleSpanProcessor;
use OpenTelemetry\SDK\Trace\TracerProvider;

$tracerProvider = new TracerProvider(
    new SimpleSpanProcessor((new ConsoleSpanExporterFactory())->create()),
);
Sdk::builder()
    ->setTracerProvider($tracerProvider)
    ->setPropagator(TraceContextPropagator::getInstance())
    ->buildAndRegisterGlobal();

$client = new Client();
```

Those six `use` lines and three statements are everything console tracing needs: each span gets printed as output. Do not move any Claude API call above this block. Registration of the tracer provider (the object that produces tracers and owns the span processor) must be done before the first call we want traced, and we create the client last.

Two variations are allowed when you need another client. Both use the constructor's `openTelemetry` argument, whose value is an options array or `false`.

*A detailed client for debugging prompts.* Name the provider under `tracerProvider`, and ask the SDK to record content by setting `contentMode` to `'content'` in the nested `traces` array.

```php
$debugClient = new Client(
    openTelemetry: ['tracerProvider' => $tracerProvider, 'traces' => ['contentMode' => 'content']],
);
```

*A silent client for the bulk loop,* whose spans would flood the terminal.

```php
$quietClient = new Client(openTelemetry: false);
```

Passing `false` disables spans for `$quietClient` alone, so it is the switch to reach for instead of editing the shared registration.